Omar, a game developer, wrote a file to change how Claude Code talks to him. A teammate warns that it may have switched off habits like running tests before calling work done.

The teammate is right. A custom output style, a file in `.claude/output-styles/` that injects instructions into the system prompt, replaces the default output style. By default, that drops the software-engineering instructions on how to scope changes, when to add or omit code comments, what to do about security concerns, and verification habits like running tests before declaring work complete. Claude Code becomes more of a general assistant than a software engineering one. Omar can avoid the replacement with one setting in the style's frontmatter:

```
---
keep-coding-instructions: true
---
```